**`--release-idle-session-min` and `ready_idle_sessions` on the self-hosted runner**

`--release-idle-session-min` took on an extra case for the Claude Code self-hosted runner in version 2.1.337, released December 4, 2026. A session that was re-opened with nothing to run was released at the `--release-idle-session-min` value, provided that this came sooner. The same change brought a metric, `ready_idle_sessions`, which counted the sessions in that re-opened, nothing-to-run state.